**Q: While checking a server cert, our admin told me the CA "isn't active" on the Claude Enterprise MCP tunnel. Do I just add it?**

First work out why the certificate authority (CA) isn't active, since there are two cases with different fixes. An Owner looks up the fingerprint of your `ca.crt` under **Certificates** on the tunnel's page.

* **Never added:** Add the CA to the tunnel.
* **Revoked or expired:** Replace the CA.

Hold off on deploying a server certificate until its CA is active on the tunnel, because requests fail otherwise.